**Q: Can I allowlist a marketplace plugin's stdio server with `allowedPluginMcpServers`? And an empty list just means "no restriction", right? (Claude Desktop on 3P, Code sessions.)**

No on both counts. `allowedPluginMcpServers` admits MCP servers from marketplace plugins and user-installed plugins into a Code session by matching their URL against your entries. No local (stdio) server from such a plugin is admitted while the key is set, whatever the list holds.

An empty list is the strictest setting: it admits none of those plugins' servers, local or remote. Your managed servers and the servers from the organization plugins directory still load, except that directory's `.mcpb` and `.dxt` files when `isLocalDevMcpEnabled` is also `false`. A separately deployed Claude Code policy can replace these rules.